`upload` is the method on `client.files()` that adds a file to the Claude Files API from Java. It takes one `FileUploadParams` object, created with a builder, and returns a `FileMetadata` object. Calling `id()` on that result gives the identifier of the stored file. In the Anthropic Java SDK this call needs no beta header, provided the SDK is version 2.56.0 or later.

```java
import com.anthropic.models.files.FileMetadata;
import com.anthropic.models.files.FileUploadParams;
import java.nio.file.Paths;

FileMetadata meta = client.files().upload(
    FileUploadParams.builder()
        .file(Paths.get("/path/to/doc.pdf"))
        .build());
System.out.println(meta.id());
```